**Q: If I hook my API up to Claude through an MCP server, that's only useful in Claude Code, right?**

No, Claude Code is one of three places. An MCP (Model Context Protocol) server connects Claude to an API that you have access to, and once that connection exists, Claude can use the API in chat, in Claude Code, and in apps you build with the Claude API. Suppose your MCP server sits in front of a meeting room booking API. Claude could use that API during a chat conversation, during a Claude Code session, or inside an application you wrote yourself on the Claude API.